Getting Claude Code client metrics, logs, and traces into Amazon CloudWatch, Amazon Managed Service for Prometheus, or another OTLP backend takes a collector in the middle when developers sign in through Claude apps gateway on AWS. The gateway relays telemetry but doesn't buffer, aggregate, or store it. Deploy an OpenTelemetry collector, for instance the AWS Distro for OpenTelemetry (ADOT) collector, as its own internal service that answers over `https://`, and configure its exporters for the backend. Then name that collector in the gateway's `telemetry.forward_to` setting, keeping in mind that logs and traces aren't forwarded by default.